Refusing an unsold product and gathering inputs for a tool are both behaviors a developer can act out in a Claude API support prompt. In Anthropic's Python insurance chatbot, one dialogue has a customer ask about commercial insurance for small businesses, and the assistant declines and points to car and electric car insurance. Another has the assistant request the information it needs before running the quoting tool. Both dialogues sit in the `EXAMPLES` string, since sample interactions may contain guardrails and tool calls.